**My hook scans request bodies. I figured that if the body gets cut off, the server only receives the part I scanned. True?**

That's a mistaken assumption. The self-hosted Agent Proxy truncates a body longer than `SELF_HOSTED_AGENT_PROXY_HOOK_MAX_BODY_BYTES` for the request hook only, and it still forwards the whole body. Whatever lies past the cut goes out without your hook having read it.

The proxy signals this through the hook's environment: `CLAUDE_AGENT_PROXY_BODY_TRUNCATED` is `1` for a truncated body and `0` otherwise. If a rule reads the body, block the request when the value is `1`. A hook blocks by exiting 2, which gives the session a 403.